A contractor who recently joined a fintech team opens Claude Code on a company-managed laptop. It asks him to log in, even though an API key from an earlier project is still on the machine, and he assumes something is broken.

This is intended when the laptop's managed settings pin the login method:

```
forceLoginMethod: "gateway"
```

Claude Code 2.1.261, released September 4, 2026, changed machines with that pinned value to ignore a leftover API key or claude.ai login and to ask for `/login`. The contractor's fix is to run `/login` rather than to repair or re-enter the old key. The change had an exception: Bedrock, Vertex AI and Foundry sessions were unaffected, so colleagues who work through those providers saw no difference.